**Four things an estimator can say around Gate 3, compared**

In the `rfq-to-quote` skill of the Claude for Manufacturing plugin, Gate 3 is where an estimator reviews the drafted estimating model of a customer's part before hours are derived. The skill treats four kinds of statement differently.

| Statement | When it is made | Effect | Record |
|---|---|---|---|
| Generic continuation, such as "build it and go straight to the price" | Before the model was on screen | It is not a Gate 3 yes | The model stays unconfirmed |
| A yes | After the model is shown | It confirms what was shown and nothing more | Hours come afterwards |
| A correction | After the model is shown | The geometry estimate is re-emitted as `confirmed` | `approval.note`, plus who and when |
| An override | Explicitly, when the estimator says to quote on the unconfirmed model | The quote proceeds | Internal sheet, with who gave it |

The first row follows from a timing rule: the turn that shows the model does not also confirm it. An earlier request to hurry on cannot count as approval of something the estimator had not yet seen.

A yes has defined limits. It covers this model, these tolerances as read, these datums and this operation list. A later drawing revision falls outside it, no hour is approved by it, and a cost-down idea is not approved by it either.

The override differs from generic continuation in being explicit about the unconfirmed state. It also differs from a yes, because the model remains unconfirmed: every hour that the override produced is labelled as resting on an unconfirmed model.